"Installation via npm is deprecated" is the note at the top of the setup steps in the anthropics/claude-code README, which advises using one of the recommended methods instead. The deprecated route is still listed, as a global npm install:

```bash
npm install -g @anthropic-ai/claude-code
```

That command installs Claude Code from its npm package, `@anthropic-ai/claude-code`. The README's Node.js badge shows version 18+.